**Any events that look like the end of a turn but aren't?**

*Been burned by false "done" signals in other APIs, so I'm asking before I ship a Go client for Claude Managed Agents.*

Watch for two on the beta session event stream. An `anthropic.BetaManagedAgentsSessionErrorEvent` reports a problem, but work can stay open, so log it and keep reading. An `anthropic.BetaManagedAgentsSessionStatusIdleEvent` whose `StopReason.Type` is `"requires_action"` means the session is waiting on your client, so that one isn't an exit either.

```go
case anthropic.BetaManagedAgentsSessionErrorEvent:
    fmt.Printf("\n[Error: %s]\n", event.Error.Message)
case anthropic.BetaManagedAgentsSessionStatusIdleEvent:
    if event.StopReason.Type != "requires_action" {
        break events
    }
```

These cases sit in a `switch event := current.AsAny().(type)` inside a `for stream.Next()` loop labeled `events:`. Idle with any other stop reason does end the loop, as does a terminated event.